# Worked example: four refusals in a Claude apps gateway support queue

An administrator of a Claude apps gateway works through four tickets.

**Ticket 1: sign-in blocked.** A developer viewing the verification page through an embedded view sees "This request came from another site and was blocked". That is cross-site request forgery protection stopping a cross-site form POST, as expected for embedded or proxied pages. Opening the verification link directly resolves it.

**Ticket 2: no group.** A new hire gets `API Error: 400 you aren't in a group that can use this gateway. Ask your administrator to add you to one`. Each upstream (model provider entry) has a `groups` list, and the session matches none. The administrator adds the hire to a listed group in the identity provider, and the gateway picks it up at the next token refresh. Listing an upstream without `groups` last would serve everyone else. Had the provider omitted groups that its userinfo endpoint returns, `oidc.userinfo_fallback: true` would be the fix.

**Ticket 3: a refused field.** A `400` starts with `tools.0.model:` and contains `is blocked by your role's deniedModels denylist`. To allow the model, the administrator edits `deniedModels` in every `managed` policy that applies. An `availableModels` message would need only the policy that sets this developer's list, an operator allowlist message would need `models`, and `refused by this gateway:` would go back to the developer to fix that field.

**Ticket 4: telemetry denied.** The audit log shows `auth.denied` with `reason: invalid_token` on `/v1/metrics`, and `/v1/logs` can show the same. The machine's managed settings include `otelHeadersHelper`, so Claude Desktop sessions send the helper's `Authorization` header in place of the session token. The administrator removes the helper. With bundled Claude Code before v2.1.307, that header in `OTEL_EXPORTER_OTLP_HEADERS` or a per-signal form also needs removing.